An inventory lookup and a shipping-rate calculator that run in your own code can both be offered to Claude, each described by a name, a description and an input schema. Claude requests a call, and your code performs it and hands back the result. Tools defined this way are custom tools on Claude Platform. When Claude calls several tools in one response, such as both of these, that is parallel tool use.